**Q: Protocols are long documents, and I get pulled into meetings all day. If I stop halfway through with the Clinical Trial Protocol skill from anthropics/healthcare, I can pick up where I left off instead of starting over, can't I?**

Yes. The Clinical Trial Protocol skill has a modular, waypoint-based architecture, and an interrupted workflow can resume from any step. Each step of its workflow has its own output file, such as `intervention_metadata.json` from step 0 or `02_protocol_foundation.md` from step 2. The modular design also addresses length: the protocol is developed in modules so that the work stays within output token limits. A last step, Concatenate, combines all the protocol sections into `protocol_complete.md`.